**Getting an internal request app from idea to deployment**

Priya works on the IT platform team at a logistics firm and has been asked to build a small equipment-request application on ServiceNow. She already uses Claude for coding and would like to write the app, change it as feedback comes in, and ship it with the same assistant.

The ServiceNow SDK plugin covers those three steps. It is listed in the Claude marketplace at claude.com/marketplace/plugins/servicenow-sdk, and its listing says that it lets users create, edit, and deploy ServiceNow applications with the Fluent SDK through Claude. Priya opens that page and selects "Add to Claude". The plugin's stated scope matches her plan: creating the application, editing it after review, and deploying it. The listing shows one included component, a skill named now-sdk.